**Q: I paste my broken code and the library's documentation into one prompt and ask Claude to debug it. How do I keep it from mixing the two up?**

Put each in its own XML tag. When code and documentation run together with no boundaries, Claude is left guessing which lines are the buggy code and which are documentation. Wrap yours in `<my_code>` and the reference text in `<docs>`:

```
<my_code>
from datavortex import Pipeline, DataSource

def process_data(input_file, output_file):
    pipeline = Pipeline()
    source = DataSource.from_csv(input_file)
</my_code>

<docs>
# Creating a data source from data vortex
csv_source = DataSource.from_csv("data.csv")
</docs>
```

With this layout, Claude can easily see that the first block is what needs debugging and the second is reference material.